**The dangerous-rm check in Claude Code 2.1.281**

The dangerous-rm check, which flags certain removals in Claude Code, was improved in version 2.1.281 to cover more targets. In addition to what it flagged before, it flags a removal at any of these:

- a shell variable followed by a top-level directory name
- a variable derived from the working directory
- a target made up only of backslash